Priya, a freelance data engineer, wants to try an agent that keeps notes from one session to the next. She opens a sample notebook in Jupyter, and the first import fails because nothing is installed yet.

The notebook she opened is "Memory & context management with Claude Sonnet 4.6" from the Claude Cookbook, published May 22, 2025. It demonstrates Claude's memory tool and context editing in Python and requires Python 3.10 or higher. Its dependencies can be installed in either of two ways from a notebook cell. The direct route names three packages: `anthropic`, `python-dotenv` and `ipykernel`.

```python
%pip install -q anthropic python-dotenv ipykernel
```

The other route reads the package list from a requirements file:

```python
%pip install -q -r requirements.txt
```

Priya needs only one of the two commands. She runs the direct install and moves on to configuring her API key.